Submitting a secret through a Claude Tag setup link doesn't give Claude access to the service right away. The teammate's credential stays inactive and waits until the admin approves it. To make that decision, find the row marked **Approval needed**, select **Review**, and choose between **Approve** and **Reject**. That row is in claude.ai admin settings on the **Requests** tab, which you reach from **Notifications** or the bell at the top of the page. Enterprise organizations that have **Home** find the same tab under **Home** instead.